Stopping the damage from a nonconformance and explaining why it happened are separate jobs, and the first does not wait for the second. Suspect parts get found and held while the root cause is still unknown, and a plan that holds off until a diagnosis arrives does not count as containment at all. This is the position taken by the `ncr-writeup` skill's scope-and-containment reference in Anthropic's Claude for Manufacturing plugin.